A lecturer's assistant is scripting a way to fetch the recording of last Thursday's seminar, one session in a weekly series on Zoom. She has two identifiers to choose from and is unsure which to send.

She should send the UUID, the identifier for one specific meeting instance, which is generated per occurrence of a recurring meeting. The Meeting ID is the numeric identifier that a recurring meeting reuses. The API Architecture reference in the Zoom Plugin, a partner-built Claude plugin in Anthropic's knowledge-work-plugins repository, maps Zoom REST API tasks to identifiers:

| Use Case | Use |
|---|---|
| Get a scheduled meeting | Meeting ID |
| Get a past meeting instance | UUID |
| Get recordings for a specific session | UUID |
| Report on a specific occurrence | UUID |

To look up the seminar as scheduled, she would use the Meeting ID instead.